**`type` and `code_artifact_id` in the Delete Code Artifact response**

`type` and `code_artifact_id` are fields of the object returned by a successful call to the Claude Compliance API's Delete Code Artifact endpoint, `DELETE /v1/compliance/apps/code/artifacts/{artifact_id}`. The `type` field is the constant string `"code_artifact_deleted"`, which confirms the deletion. The `code_artifact_id` field is a string giving the ID of the Code Artifact that was deleted. Content removal itself completes asynchronously after this response.